A systems administrator at a university lab is choosing a machine for the proxy that will sit between Claude's Slack sessions and the outside world. She pictures it as a pipe that can't see inside calls to Anthropic, so any shared box seems fine.

Claude Tag's self-hosted Agent Proxy (public beta, for sessions in a self-hosted environment) sees more than that. By default it decrypts connections to the Anthropic API, which carry model calls, claude.ai connector calls, and the session's transcript. In memory, it keeps the runner and session tokens that the Anthropic API accepts directly; runners are what sessions run on inside her network. The proxy also sees the secret a runner starts with, either the environment secret or an on-demand runner's single-use secret, and sends it to Anthropic to check it. Whichever machine she picks handles all of that.